**Building and testing Python servers with mcp-builder**

Anthropic's mcp-builder skill, in the anthropics/skills GitHub repository, gives two steps for building and testing an MCP (Model Context Protocol) server written in Python. The first is to verify syntax:

```
python -m py_compile your_server.py
```

The second is to test the server with MCP Inspector. For detailed testing approaches and quality checklists, the skill points to its language-specific guides.